**Worked example: preparing a product campaign with Meta Ads Skills - Automations.app**

Suppose a marketer at an online shoe shop wants to advertise on Facebook and Instagram and has added the Meta Ads Skills - Automations.app plugin to Claude. Four of its skills match parts of the preparation. The order below is this marketer's choice.

The marketer begins with `meta-ads-campaign-planning`. This skill plans a Meta Ads Manager campaign across both platforms, so the marketer settles the three things that the plan aligns to: a single objective, the conversion location, and a measurable business outcome.

Next comes the creative, meaning the ad material itself. The shop has several variants intended for feeds, Stories and Reels. `meta-ads-creative-placement-qa` plans and QAs (quality-checks) variants for those three placements, and it does so without assuming that one crop or one format will work everywhere.

The shop also runs catalog ads and wants to try dynamic creative tests. Before those tests, `meta-ads-catalog-ads` is the relevant skill. Its review covers three items: the health of the catalog feed, the eligibility of item sets, and product ID joins.

Finally, the marketer wants to compare two approaches in an experiment. `meta-ads-ab-test-design` designs a Meta Ads experiment around a single variable, so the marketer picks one thing to change. The design also includes a meaningful conversion metric and guardrails.